When a call to the beta Claude Tag API comes back with `401`, authentication failed: either no key header reached the API, or the key in it was one that the API couldn't recognize. Claude Enterprise organizations, the only ones with access, authenticate with an Enterprise Admin API key. Check that the request includes such a key and that it is placed in the header named `x-api-key`.